**Exit ticket placement in ELA lesson plans (`k12-lesson-plan-creation`)**

The exit ticket, as the ELA reference of Anthropic's `k12-lesson-plan-creation` skill defines it, is the last phase of the Lesson Sequence. The skill is in the GitHub repository anthropics/k12-teacher-skills and builds standards-aligned lesson plans. The ticket's content is registered once in the `shared` part of `lesson.json` and pulled in under its phase header:

```
from_shared:exit_ticket
```

It consists of a single item, and that item targets the hardest inference or application that the lesson's standard requires.